The Zoom Calendar event scopes, as listed in `granular-scopes.md` (the granular OAuth scopes reference of the Zoom plugin in Anthropic's knowledge-work-plugins repository), cover the basic operations on calendar events:

- `calendar:read:event` gets a specified event.
- `calendar:read:list_events` lists the events on a calendar.
- `calendar:write:event` inserts a new event.
- `calendar:update:event` updates an event.
- `calendar:delete:event` deletes an existing event.

Each of the five is also listed in a form that ends in `:admin`, for example `calendar:write:event:admin`.